**Planning latency targets here. Can I expect Anthropic's DRACO speedup from the elapsed-time clock to transfer exactly to my agent?**

Treat it as a relative guide. The Claude Opus 5.5 agents used search and fetch tools hosted by the evaluation harness, plus Python and a shell in a sandbox. Those tools set part of the time and yours will run at another speed, so Anthropic reports ratios between configurations instead of minutes. The DRACO research savings also probably look slightly larger than they are. Each agent's tool use passed through an Anthropic-internal safety check that customer requests don't have, adding time to every request. Without the urgency sentence and clock, the single agent made about twice as many DRACO requests, and the team about a third more.